Sam, a UI developer, copies 200 lines of a button component into the prompt so that Claude can see it, then does the same with the team's design guidelines. Claude Code makes this unnecessary through @-references. Typing `@` followed by a file path pulls that file directly into context, which means Claude has its contents to work with. One prompt can hold more than one reference:

```
the styles in @src/components/Button.tsx look off, check against @docs/design-system.md
```

Here Claude Code gets both the component and the design system file with nothing pasted. An @-reference works for whole directories too, so Sam can point at a folder of components instead of naming each file. When a path slips his mind, typing `@` and then pressing Tab brings up autocomplete.